A Bundle target is one attachment of a Claude Tag Bundle (a named set of access for Claude) to a Slack channel or workspace, and it is the unit that a detach removes. Other targets of the same Bundle stay in place, so Claude keeps the access through them. A channel whose workspace also has the Bundle is the typical case. Sessions that are running might also retain the Bundle's plugins and instructions. This applies to the Claude Tag API, in beta for Claude Enterprise organizations only.